An IT lead at a law firm, Devon, knows who the firm's heaviest Claude users are. He can't tell which models and products each of them relies on, because every person shows up as one lump total.

On the Claude API's `GET /v1/organizations/analytics/user_usage_report`, the `group_by[]` parameter breaks each user's row out by dimension:

```http
GET /v1/organizations/analytics/user_usage_report?starting_at=2026-04-01T00:00:00Z&group_by[]=model&group_by[]=product
```

It accepts the same values as the bucketed `/usage_report` endpoint: `claude_tag_category`, `claude_tag_user_id`, `context_window`, `inference_geo`, `model`, `product`, `rbac_group_id`, `slack_channel_id` and `speed`. One user may then span several rows, each counting toward `limit`. Grouping by `claude_tag_user_id` cannot be combined with `group_by[]=rbac_group_id` or the `rbac_group_ids[]` filter.

Devon needs a Claude Enterprise plan and an API key with the `read:analytics` scope. The endpoint is legacy, and new integrations should use `GET /v1/organizations/analytics/usage`.